**What an `estrg_` ID identifies in the Claude API**

A value such as `estrg_01SDCCSbTxrXDpWc1phhtcfK` identifies an External Storage, the organization-owned cloud bucket that Anthropic writes Workspace inference data to. The `estrg_` prefix does not hold everywhere. If you work through Claude Platform on AWS and the storage has `provider_config.type` set to `aws`, the bucket's ARN serves as its ID. Whichever form applies, it goes into the URL of the beta Get External Storage endpoint as the string path parameter `external_storage_id`.